The Claude Agent SDK executes an agent inside a process that you operate. Claude Managed Agents, in beta under the `managed-agents-2026-04-01` header, executes it in Anthropic's infrastructure. Hosting is the main difference between the two, since both products work with agents, tools, and sessions. Most of a migration therefore consists of taking each SDK configuration object and finding its API-side equivalent. Parts of this migration path don't apply as written on Amazon Bedrock, which has its own Managed Agents guidance to read first.